Lena, a developer on a finance operations team, wants counts of transactions by category rather than thousands of individual rows. She asks how Claude gets such totals when it profiles an organization's activity.

The `tres-erp-rule-suggestions` skill in the TRES Finance plugin for Claude Code uses one grouped-count pattern for its transaction profile: `subTransaction` with a `groupBy` list, a `COUNT` aggregation on `id` aliased `"count"`, and an `aggregationLimit`. Here is one instance:

```graphql
query {
  subTransaction(
    groupBy: ["tx.classification.activity"]
    aggregations: [{field: id, function: COUNT, alias: "count"}]
    aggregationLimit: 100
  ) {
    groupedAggregations { groupKey results { alias value } }
    aggregationPageInfo { hasNextPage totalCount }
  }
}
```

Each group arrives with its `groupKey` and a count under `results { alias value }`. The tag, asset-class and wallet-by-asset-class queries also request `aggregationPageInfo { hasNextPage totalCount }`; the wallet, financial-action and counterparty queries do not.